The MongoDB cookbook's Docker sandbox for Claude Managed Agents, in anthropics/claude-cookbooks, has no webhook. This sets it apart from the webhook-started self-hosted sandbox providers in the claude-quickstarts repository. Work arrives because `ant beta:worker poll`, running on the host, long-polls the environment directly. As a result, nothing on the host needs to be exposed to the internet.